**Per-request `_meta` fields in MCP**

The `_meta` of every request in Model Context Protocol (MCP) version `2026-07-28` must carry two fields: `io.modelcontextprotocol/protocolVersion` and `io.modelcontextprotocol/clientCapabilities`. Clients should also include `io.modelcontextprotocol/clientInfo`. A request that lacks either of the two required fields is rejected with error `-32602` (Invalid params). That same code is returned for many other malformed inputs.